**Q: I set `max_uses` to 5 on Claude's web search tool, assuming that means I get five results back. Is that what it controls?**

`max_uses` counts searches, not results. In the Claude API's built-in web search tool, a single search already returns multiple results. After reading them, Claude may decide it needs follow-up searches, and `max_uses` caps how many searches it can perform, which prevents excessive API calls. This Python schema allows up to five:

```python
web_search_schema = {
    "type": "web_search_20250305",
    "name": "web_search",
    "max_uses": 5
}
```

Each of those five searches can bring back several results. The tool also has to be enabled by your organization first, at https://platform.claude.com/settings/capabilities.